**`initial_events` on `POST /v1/sessions`**

`initial_events` is an optional array on Create Session, the beta Claude API endpoint for Managed Agents. It sends events to the session at creation, and they are processed in order. The maximum is 50 events. Two event types are supported: `user.message`, which sends a user message to the session, and `user.define_outcome`, which defines an outcome the agent should work toward. On receipt of a `user.define_outcome` event, the agent begins work.